`BetaIPAllowlistChangesDisabledErrorDetails`, `BetaIPAllowlistBusyErrorDetails` and `BetaIPAllowlistVersionMismatchErrorDetails` are types of the `details` object in errors from the Claude API's beta IP Allowlist API. In that order, they belong to `ip_allowlist_changes_disabled`, `ip_allowlist_busy` and `ip_allowlist_version_mismatch`, three errors of POST `/v1/organizations/ip_allowlist`. Each type has a single field, `error_code`, which repeats the code of its error. For example, `BetaIPAllowlistBusyErrorDetails` holds only `error_code: "ip_allowlist_busy"`.